**My notes say to fetch an agent with `ant agents retrieve` and tack on a beta header. Is that right?**

Both parts need fixing. In the Anthropic CLI (`ant`), agents are a beta resource of the Claude API, so they sit under the `beta:` prefix:

```sh
ant beta:agents retrieve --agent-id agent_01...
```

Sessions, environments, deployments, vaults and memory stores carry the same prefix. As for the header, leave it off. For these beta resources, `ant` sends the correct `anthropic-beta` header on its own, so there is nothing to add by hand. The exception is when you deliberately want a different value from the one the CLI picks; in that case, override it with `--beta <header>`.